Matching tags matter when you push images for a new release of self-hosted Claude Managed Agents on Kubernetes. Whatever tag the release's other images use has to be applied to one more image in deployments that have this customization: the image for the egress gateway. Deployments that run the egress gateway build and push it again on each upgrade.